When identical text counts as roughly 30% more tokens after a move from Claude Sonnet 4.6 or an earlier model to a Claude 4.7 or later model, the cause is a change of tokenizer. The older models use the previous tokenizer, while Claude 4.7 and later models, along with Claude Mythos Preview, use a newer one that helps them perform better across many tasks. The 30% figure is approximate, since content and workload shape determine the actual increase.